An online furniture shop is retiring its old returns-email drafter next month while its review summarizer keeps running. Both call Claude from Azure under different managed identities, and the team wants to cut off the first without touching the second.

That is simple when Workload Identity Federation is set up with one federation rule per managed identity. A federation rule decides which Microsoft Entra tokens can be exchanged for an Anthropic access token. If a single rule authorizes several identities, disabling it affects all of them. With separate rules, one workload's access can be revoked and the others are unaffected. Give each rule its own exact `oid`, the identity's full object ID:

```json
{
  "name": "returns-email-drafter",
  "issuer_id": "fdis_...",
  "match": {
    "audience": "<APP_ID>",
    "claims": {
      "oid": "9f8e7d6c-1a2b-3c4d-5e6f-...",
      "tid": "<TENANT_ID>"
    }
  },
  "target": {
    "type": "service_account",
    "service_account_id": "svac_..."
  },
  "workspace_id": "wrkspc_...",
  "oauth_scope": "workspace:developer",
  "token_lifetime_seconds": 600
}
```

Create a second rule that matches the review summarizer's object ID.